**How can I check which IP ranges our organization allows, and whether that list is actually switched on?**

One request answers both. The Claude API's Get IP Allowlist endpoint, among the beta Organization endpoints, retrieves the organization's IP allowlist together with whether it is enforced:

```
GET /v1/organizations/ip_allowlist
```

The list's contents and its enforcement are separate things. Replacing the list with `POST /v1/organizations/ip_allowlist` does not turn enforcement on or off, so this `GET` is where you read the ranges on the list and the enforcement state side by side.